A corporate network architect runs appliances that tidy outgoing web requests by dropping headers they don't recognize and trimming query strings. A team tells him that their new gateway for Claude Code runners will send traffic across his network to Anthropic.

That cleanup can't apply to the Claude Code self-hosted Agent Proxy, which is in public beta. No device between the proxy and the Anthropic API may remove headers or query parameters. The requirement holds on the direct route, and it holds equally when traffic goes through a corporate egress proxy.

He should trace the path from the proxy to the Anthropic API on port 443 and confirm that each device along it leaves the headers and query parameters in place, adjusting any rule that strips them.